A developer at a travel company is about to turn a specialist subagent into a tool that the main agent calls. He wonders whether his eval would notice damage to requests that pass through several agents in a row.

Step 4 of the skill in Anthropic's single-agent-loop-kit repository checks that before anything changes:

```bash
python3 <skill folder>/scripts/chain_coverage.py <traces file> .claude/hillclimb/<flow> baseline --exclude <router> --agent <name>
```

Every chain the script lists needs a baseline task that runs the whole chain and grades its end. Next comes the "Break map" in `PLAN.md`, read for the rows this kind of change can cause. If a chain or break the change touches has no task, the skill says to stop and say so. A chain needs its task before the change, while a gap in the break map is the person's call. The reason given: "A change measured on an eval that cannot see its chains has not been measured."